A `failed` dream still reads `failed` after it has been archived, and the same holds for `completed` and `canceled`, the other terminal states in which archiving is allowed. Dreams are the research-preview memory curation jobs of Claude Managed Agents. The step cannot be reversed, and it has no effect on the output memory store, which remains a matter for the Memory Stores API. What records the change is the field `archived_at`, spelled `archivedAt` in the Java and PHP SDKs and `ArchivedAt` in C# and Go.